Darnell maintains a hardened Windows baseline for a federal field office, and his Group Policy lists exactly which accounts may log on as a service. In a pilot of Claude Desktop for Claude for Government, Claude's workspace for agentic tasks won't come up on the locked-down PCs.

His list is the place to look. Cowork, the agentic workspace in Claude Desktop, needs its virtual machine to start, and Windows security policy can block that workspace. When a baseline manages the **Log on as a service** right through Group Policy or MDM, the right must include the built-in group `NT VIRTUAL MACHINE\Virtual Machines`, whose SID is `S-1-5-83-0`. The same group must stay out of **Deny log on as a service**.

Darnell adds the group and reviews the deny list. Run as an administrator, the Cowork readiness check can read this right on a device.